Two engineers at a publishing house disagree about the LiteLLM proxy that serves as the LLM gateway for their Claude for M365 Office add-ins. One wants to always pull whatever is newest. The other wants to freeze the year-old build forever because it has never broken.

Neither approach is right. The gateway should run a current stable LiteLLM release, pinned to an exact version or image digest instead of `latest`, and be upgraded when LiteLLM publishes a security fix. Staying old is risky because older releases have known flaws, including ones that let callers run commands on the gateway host. Floating tags have their own history: for part of October 21, 2026, the `latest` Docker tag, along with `v1.107.0`, `main-latest`, and `main-stable`, pointed to a compromised image. When choosing the pin, they must skip PyPI versions 1.82.7, 1.82.8, and 1.107.0.